`login.microsoftonline.us` and `graph.microsoft.us` are the Microsoft Entra sign-in host and Microsoft Graph host that GCC High deployments of the local Microsoft 365 connector use in Claude Desktop on 3P. DoD deployments, with `azureCloud` set to `us-gov-dod`, use `dod-graph.microsoft.us` for Graph. These hosts take the place of `login.microsoftonline.com` and `graph.microsoft.com`, and they follow the `azureCloud` value in the connector's entry. The local connector is a server that Claude Desktop runs on each user's device, and its Microsoft 365 data needs no egress to any Anthropic host.